**Added `_meta.ui.domain` to my resource. Now Claude Desktop shows an error where my MCP App should be. Why?**

The value most likely failed validation. Claude compares an MCP App's `_meta.ui.domain` with the connector URL, and when the check fails on the web or in Claude Desktop, it displays an error and does not render the app.

The accepted value is exactly `{hash}.claudemcpcontent.com`, where `{hash}` is the first 32 hexadecimal characters of the SHA-256 digest of the full connector URL. The two usual causes of a mismatch are hashing a URL that differs from the one Claude connects to, and setting the field on a local stdio server, which has no URL to hash.